Which Anthropic documents cover a member of a Team or Enterprise plan depends on the role Anthropic is playing with the data. Where Anthropic is the data processor for a Claude for Work plan, its Consumer Terms of Service and Privacy Policy do not apply to that use. When Anthropic serves the organization as a data controller, the collection, use and sharing of personal information are described in Anthropic's Privacy Policy.